**Two branches for OpenSciEd: a comparison**

Anthropic's `k12-lesson-plan-creation` skill (repository anthropics/k12-teacher-skills) splits science lessons into two branches according to whether the teacher appears to use the OpenSciEd (OSE) curriculum. Claude is told to search the whole conversation, not only the latest prompt, for the name ("OpenSciEd", "OSE"), for OSE terminology (anchoring phenomenon, driving question, consensus model, "figuring out"), or for context that makes OSE use probable. Signals make the teacher "OSE-confirmed"; their absence makes the teacher "not OSE-confirmed".

Both branches consult the OpenSciEd materials in the Learning Commons Knowledge Graph, and both end in original content.

| | OSE-confirmed | Not OSE-confirmed |
|---|---|---|
| Use of OSE materials | To understand the phenomenon, practices and routines OSE uses for the standard | As an HQIM design exemplar, calibrating quality from phenomenon selection, practice foci and task logic |
| What Claude writes | A distinct lesson that complements what the teacher already has, with an original investigation and discussion sequence covering the same three-dimensional learning differently | Original content |
| What is ruled out | Replicating or lightly adapting any OSE lesson | "Consensus model", driving question framing, and OSE unit or lesson references |
| OSE language | Used throughout | Not used |

In the OSE-confirmed branch, five features are layered on top of the grade-band structure:

- Learning targets read "Students will figure out…" or "Students will use [SEP] to [DCI/CCC]".
- A driving question is posted and revisited when the lesson closes.
- Revising the consensus model is the primary move for building an explanation.
- A class tracking board, or "what we know / what we're still figuring out", is updated each lesson.
- Claim–Evidence–Reasoning (CER) is the formative writing structure.